# Worked example: one email tool under different approval settings

A Team plan organization has used Claude's Microsoft 365 connector since before November 9, 2026. It has two Microsoft 365 connectors and hasn't enabled HIPAA. The tool in question is `outlook_send_mail`, one of the 11 tools for which users can't choose Always allow until an admin does.

**Starting point.** Priya asks Claude in chat to email meeting notes. She is in neither "Automatically approve" nor "Skip all approvals" mode, so Claude asks her to confirm. It would also ask, in chat or Cowork, before forwarding mail, sending a Teams message, setting an automatic reply, or creating, changing, deleting, or responding to a calendar event.

**The admin acts.** On or after November 9, 2026, an admin sets `outlook_send_mail` to Always allow. It has to be saved on both connectors. The limit then ends right away for that tool, and users can choose Always allow. Marco had chosen Always allow for it in the past; that earlier choice can take effect immediately, so Claude may stop asking him. In an organization with HIPAA enabled, the admin's setting wouldn't end the limit.

**Unattended work.** With Always allow, Claude may send mail without asking anyone first. That includes "Automatically approve" mode and some scheduled tasks, such as a Claude Code routine or a cloud scheduled task set to "Automatically approve." If a cloud scheduled task needs a tool that is on Always ask, it may wait for approval or finish without that tool.

**Keeping a manual check.** In "Automatically approve" mode, these actions can run unprompted unless an automated check flags them as risky or the organization requires approval, and the check can miss risky actions. To approve sends herself, Priya uses Manual or sets the tool to "Always ask" if that option is available.